**Q: I look after social accounts for a handful of brands, and a colleague told me the Abency plugin for Claude only posts to Facebook and Instagram. We do a lot of video, so that would rule it out. Is she right?**

No, the list is longer. According to Abency's listing in the Claude marketplace, the plugin lets you create and schedule social media posts from Claude on five networks: Facebook, Instagram, LinkedIn, TikTok and YouTube. You ask in natural language, and no dashboard has to be opened. Three entries in Abency's tool list relate to posts by name: `create_post`, `delete_post` and `get_post_status`.